Marketing spend at a software startup jumped in March, and a staff accountant must write it up for the monthly review. He is unsure what a complete explanation should contain.

The financial-statements skill in Anthropic's finance plugin tells Claude to take six steps for each material variance, meaning one large enough to require investigation. First, quantify it in dollars and percent. Second, identify whether it is favorable or unfavorable. Third, decompose it into drivers, using categories such as volume, price, mix, timing and currency. Fourth, provide a narrative explanation of the business reason. Fifth, assess whether the variance is temporary or represents a trend change. Sixth, note any actions required, such as further investigation, a forecast update or a process change.

The skill assists with financial statement workflows but does not provide financial advice, and it says qualified professionals should review statements before reporting or filing.